**I read `has_more` and `last_id` to page through files in Claude's Files API. A teammate's responses have neither field. Why would ours differ?**

One of you sends the `files-api-2025-04-14` beta header and the other doesn't. The list endpoint behaves differently in each case:

| | With the header | Without it |
| --- | --- | --- |
| Response | `{ data, has_more, first_id, last_id }` | `{ data, next_page }` |
| Cursors | `before_id`, `after_id` | `page`, or up to 100 `ids[]` |

Your teammate is on the current shape. To get the next page there, pass the `next_page` value back as the `page` query parameter. To look up known files, send up to 100 `ids[]` instead. Once the header is gone, `before_id` and `after_id` return a 400 error.